Suppose a team already has tools running on a remote MCP server and wants Claude to use them in an ordinary Messages API call. The team's code does not need to establish the MCP connection, because Anthropic can do that server-side and let Claude call the hosted tools directly. The Claude API feature that provides this is the MCP connector, which is in beta.